**Handover memo: Priya's Security posture attestations after her account is deleted**

Tomas, you are taking over the controls that Priya handled on the Security posture page in claude.ai. Each attestation she made records how our organization stands on one security control. Here is what happens to those records.

What exists today: for each control, Anthropic stores fields that include the control, the value Priya chose (Completed, Accepted risk, or Failed), when she attested, any end date, and her account. For an automatic or information-only control, the fields in some cases also hold a copy of the control's value as it stood when she attested. Where she saved a written answer, that answer is the attestation's comment.

When her account is deleted: the attestations stay in storage. Their fields are kept without her account, and her comments are kept.

Where her involvement can still be recorded: the Activity Feed can hold a separate record of who attested. Deleting her account does not remove it. It also outlasts clearing or replacing the attestation, and even deletion of the organization. That record never contains the comment, so do not count on the feed to recover what she wrote.

When you attest to one of her controls: your save replaces the fields. The existing comment has three possible outcomes, since it can be kept, replaced, or deleted. These effects apply unless the page refuses the save. Since deletion is among the outcomes, look at her comment before you attest if you want to know her reasoning.